A data engineer has seen the kind of entry written in capitals when a consolidation rule is created, and wonders whether to write it the same way when counting gas payments. In TRES Finance the two use opposite casing, and the tres-rollup-rules skill in the TRES Finance plugin for Claude Code points this out. On the `subTransaction` query, the sub-transaction type filter is `type: String` or `type_In: [String]` (FinancialAction), and it takes lowercase values such as `"gas"` or `"reward"`. The rollup rule mutation has a `subtxType` enum that is UPPERCASE. So the count is written like this:

```graphql
subTransaction(type_In: ["gas"]) { totalCount }
```

To break results down by type without picking one in advance, `groupBy: ["type"]` works too.